Back from a month on another project, a developer reopens her board-game rules assistant and starts following the local setup steps from the top. At the step that writes secrets, she sees the folder already has a hidden file from last time and wonders whether to replace it.

She keeps it. For self-hosted Claude Managed Agents, Docker Compose reads the stack's secrets from `.env`, located beside `docker-compose.yml`. When one exists from an earlier run, the creation command is skipped. Only a first-time setup runs it:

```bash
(umask 077; set -C; cat > .env) <<EOF
CMA_PG_USER=cma_server
CMA_PG_PASSWORD=$(openssl rand -hex 32)
ANTHROPIC_API_KEY=sk-ant-...
CMA_SERVER__API_KEY=$(openssl rand -hex 32)
CMA_STORE__CREDENTIALS_ENCRYPTION_KEY=$(openssl rand -base64 32)
EOF
```

A newly written file still needs `sk-ant-...` replaced with a Claude API key in an editor. Her existing file lets her move straight on to starting the containers.